**Can I symlink `managed-settings.json` to a shared folder so my team can tweak it? What permissions does Claude Desktop expect on Linux?**

A symlink won't be honored. Claude Desktop on third-party (3P) accepts `/etc/claude-desktop/managed-settings.json` only when the user it configures can't edit it.

The file must be:

- a regular file, not a symlink
- owned by root
- readable by the users it configures
- not group- or world-writable

The directory `/etc/claude-desktop` must be:

- a directory, not a symlink
- owned by root
- not group- or world-writable

Making the file group-writable for your team fails these checks just as the symlink does, and the app rejects the file. Place a root-owned copy at the path itself.